A yoga studio owner has one audience setup on Facebook that brings in sign-ups. She wants to copy it, aim the copy at a different group, swap in a video, and put some money behind a post that members liked.

Meta Ads (Facebook Ads) changes are covered by the Windsor.ai plugin in the Claude marketplace. According to its listing, the plugin can create campaigns, ad sets and image or video ads. It can also duplicate ad sets, edit targeting, bids and creative, set budgets, pause or enable, and boost posts.

Her plan becomes four requests in chat: duplicate the ad set, edit its targeting, create a video ad, and boost the post. Windsor.ai's listing adds that each change needs her confirmation before it runs, and that new campaigns, ad sets and ads start out paused.